Lena, an identity engineer, is helping a colleague set up automatic connection to a vendor's tool server. He says he tried three times, but she finds only one record.

The relevant Claude Compliance API activity is `mcp_server_managed_auth_issuer_registered`. It is recorded when an administrator asks an MCP server's authorization server to trust an identity issuer for the organization's enterprise managed authorization (auto-connect). Despite the word "registered," the event appears whether the server accepted the request, refused it or gave no clear answer, so its presence does not prove success.

Missing records have an explanation too. Most attempts that ended before Claude tried to send the request are not recorded, for example when the administrator declined at the authorization server's sign-in page. Rarely, an attempt that got further also goes unrecorded.

```http
GET /v1/compliance/activities?activity_types[]=mcp_server_managed_auth_issuer_registered
```